A teammate reviewing a dependency-upgrade reporter raises a worry. The lead agent runs on `claude-opus-5-6` with a long prompt about house style, and a changelog-reading helper was just attached to it. Will the helper pick up that prompt and model, and be charged like the lead?

It won't. In a Claude Managed Agents (beta) multiagent session, the coordinator's roster lists the agents it can delegate to, and each entry is only a reference. The changelog reader runs on its own `model`, `system` and `tools`, as defined when that agent was created. Its tokens are billed at its own model's rates, so a helper on `claude-haiku-5-5` is charged as Claude Haiku 5.5, and this is why a smaller worker model lowers cost.

Any instruction or tool the helper needs must therefore be in its own configuration. The `{"type": "self"}` entry differs: it spawns copies that share the coordinator's model, system prompt and tools.